A junior actuarial associate, Hana, has been copying ranges out of a reserve workbook and pasting them into a chat one tab at a time so that Claude can look at them. The prior-year filing memo is sitting in the same valuation folder, still unshared.

Claude Academy's reserve review workflow, which begins in Claude Cowork, offers two simpler ways to hand over the material. Hana can drag the reserve workbook and the prior-year filing memo into the conversation. Or she can give Claude access to the valuation folder in the Claude desktop app, so that Claude reads the workbook from there. Either route supplies the files for the first stage of the review, in which Claude validates the formulas and compares the quarter with the prior period.